`client.beta().environments().archive(...)` in the Anthropic Java SDK archives a Claude Managed Agents environment, identified by its ID. After the call, the environment is read-only. Existing sessions that were created with the environment's ID are not ended by the archive: they continue. The method belongs to the SDK's beta namespace.

```java
client.beta().environments().archive(environment.id());
```